**`inferenceVertexOAuthLoginHint`**

`inferenceVertexOAuthLoginHint` is an optional configuration key for Claude Desktop on 3P with Google Cloud's Agent Platform (formerly Vertex AI). It applies to in-app Google sign-in that has been federated to a third-party identity provider (IdP), with Cloud Identity acting as the broker. When the key is set, Google skips its own account chooser and sends the user straight to the organization's IdP, with the user's identity already filled in.